After a night of overlapping alerts, an on-call engineer wonders in what order he would build an assistant that investigates incidents, remembers what the team has seen before and writes up the result.

The Code with Claude workshop "Ship Your First Managed Agent", in the anthropics/cwc-workshops repository, builds its SRE (site reliability engineering) agent in four stages:

1. It begins as one agent with a runbook Skill and custom tools.
2. It becomes multiagent, with an incident commander and an investigator thread per page on the on-call dashboard.
3. It gains memory stores, which hold team history plus the agent's own notebook.
4. It gains file output, a postmortem PDF that the participant downloads.

The second stage addresses his overlapping alerts, since each page gets its own investigator. The code goes into `agent.py`, which Claude Code fills in one part at a time.